`usage.total_tokens` is fully supported in the Claude API's OpenAI SDK compatibility layer, along with its two companions, `usage.prompt_tokens` and `usage.completion_tokens`. Together they give the token counts for a call made to Claude with an official OpenAI SDK. This Python example assumes a `client` whose base URL is `https://api.anthropic.com/v1/`.

```python
response = client.chat.completions.create(
    model="claude-haiku-5-5",
    messages=[{"role": "user", "content": "Who are you?"}],
)
print(response.usage.prompt_tokens)
print(response.usage.completion_tokens)
print(response.usage.total_tokens)
```